Late on a Friday, Luis, the operations lead at a small fitness-coaching company, has to remove one departed member's record from Anthropic's platform by hand. The automated job is not finished yet, and all he has is a terminal and an API key.

A single curl command against the Claude API's Delete User Profile endpoint handles it. Luis first confirms that the app no longer sends the member's profile ID. He then sets `USER_PROFILE_ID` to the `uprof_` value and `ANTHROPIC_API_KEY` to his key, and runs:

```bash
curl https://api.anthropic.com/v1/user_profiles/$USER_PROFILE_ID \
    -X DELETE \
    -H 'anthropic-version: 2026-10-21' \
    -H "Authorization: Bearer $ANTHROPIC_API_KEY"
```

The `-X DELETE` flag sets the method, and the key travels as a bearer token in the `Authorization` header.